Beatriz manages stock for a bicycle shop. Her Claude Code plugin needs a command that adds one new item to an outside system, and she does not want it sent off with required information missing.

The simple tool call pattern fits. It is the first of the patterns in the tool-usage reference of the plugin-dev toolkit's mcp-integration skill, and it is a single call to an MCP (Model Context Protocol) tool with validation:

```markdown
Steps:
1. Validate user provided required fields
2. Call mcp__plugin_api_server__create_item with validated data
3. Check for errors
4. Display confirmation
```

The check on required fields comes before the call, so the tool receives validated data. The check for errors comes before the confirmation is displayed. Beatriz keeps the four steps in that order and replaces the example name `mcp__plugin_api_server__create_item` with the full name of her own plugin's tool.